# The roadmap-update Skill: An Overview

Anthropic's GitHub repository anthropics/knowledge-work-plugins contains a Product Management plugin, designed primarily for Cowork, Anthropic's agentic desktop application, and also usable in Claude Code. One of its skills, roadmap-update, gives Claude instructions for updating, creating or reprioritizing a product roadmap. The plugin is installed with two commands:

```
claude plugin marketplace add anthropics/knowledge-work-plugins
claude plugin install product-management@knowledge-work-plugins
```

A user invokes the skill by typing `/roadmap-update` and then a description of the update.

## Situations it is meant for

The skill's description names four occasions for using it:

- A new initiative is being added, and someone must decide what moves to make room.
- New information has come in, and priorities need to shift.
- A dependency has slipped, so timelines have to move.
- A Now/Next/Later view, a roadmap grouped by how soon work will happen, has to be built from scratch.

## How the work is organized

The workflow runs in four steps. Claude first works to understand the current state of the roadmap. It then determines the operation by asking what the user wants to do. Third, it generates a roadmap summary, and finally it follows up.

The second step offers five operations:

1. **Add item**: put a new feature, initiative or work item on the roadmap.
2. **Update status**: change the status of existing items.
3. **Reprioritize**: change the order or priority of items.
4. **Move timeline**: shift the dates for items.
5. **Create new roadmap**: build a roadmap from scratch.